The IAM permission set for Claude Models on Google Cloud (Anthropic managed) has 74 permissions, and together they authorize 118 API routes. A route needs one permission, but a permission can serve several routes: `skills.get` covers four and `files.get` covers two. Whether an organization can use a given route also depends on feature support, so some of the 118 might not be available to it.